**Q: `skills` on `anthropic_beta_agent`: just one flat shape, right?**

No, there are two nested variants. The `anthropic_beta_agent` data source belongs to the Anthropic Terraform provider, which is in public beta, and it retrieves a Claude Managed Agents agent by its `agent_id`. Its `skills` attribute is a read-only Attributes List whose nested schema has two members, `anthropic` and `custom`. Each of them is a nested Attributes object with its own schema, documented as `skills.anthropic` and `skills.custom`. To get at the details of a skill, you look inside one of those two nested objects, since `skills` lists no other attributes at its own level.